# Troubleshooting: session surprises in the Claude Agent SDK

Background for all three entries: a Claude Agent SDK session is the conversation history of an agent run. It consists of the prompt, all tool calls, all tool results and all responses, and the SDK writes it to disk automatically.

## "I went back to an earlier session, but the agent's edits are still in my files"

**Cause:** Sessions store what was said and done in the conversation. They do not store the state of the filesystem, so reopening one does not roll back any file.

**Fix:** Use file checkpointing, which snapshots the file changes the agent made and lets you revert them.

## "I forked to try a second approach and expected the first approach's files to be kept separately"

**Cause:** A fork is a new session seeded with a copy of the original's history. The original conversation stays untouched, so you can return to it, but what gets copied is conversation history rather than files.

**Fix:** Keep using fork to preserve the original conversation, and rely on file checkpointing when file changes also need to be reverted.

## "I can't resume a session that ran earlier"

**Possible cause:** The run was configured to skip its local transcript. In TypeScript this happens when the `persistSession` option is `false`. In Python it happens when the `env` option sets `CLAUDE_CODE_SKIP_PROMPT_HISTORY` to `1`. A session run that way cannot be resumed.

**Fix:** Remove the setting for any task you expect to revisit.

**Related surprise:** Finding session files on disk after using either setting is expected. Skipping the transcript does not prevent every write, and some session files are still saved.